**I'm new to this. My app calls the Claude API on behalf of my own customers. How do I register one of them so that my requests can be tied to that customer?**

Use Create User Profile in the Claude API beta. A POST to `/v1/user_profiles` registers one of your end customers and gives you back an ID. That ID is what you send on the requests you make for that customer.

To see who is already registered, call List User Profiles with a GET on the same path. It lists the user profiles in your organization, and the default order is newest first.

```
POST /v1/user_profiles    Create User Profile
GET  /v1/user_profiles    List User Profiles
```